A team whose Go code already relies on the Claude API's beta tool runner may later be asked to confirm certain tool calls, such as one that deletes a file, and to check messages as they arrive. Both requests can be met while keeping the runner. The confirmation belongs in the function that carries out the tool, known as its handler. For checking, the team steps the runner and reads every message, using either `NextMessage()` or the `All()` iterator.